Starting a fresh thread is one way to lower usage in a Claude Code project (public beta on Pro, Max, Ultra, Team, and Enterprise plans). A thread is a session that Claude starts for a task. The technique applies when an existing thread has been idle longer than the cache lifetime: ask Claude to begin a new thread for the new work. It can use less because the idle thread would re-read its whole conversation on receiving a follow-up.